**Q: Zoom main REST API, the two most restricted endpoint categories: what are the limits?**

Those categories are Heavy and Resource-Intensive. According to the rate limiting guide in the Zoom plugin from Anthropic's knowledge-work-plugins repository, Heavy requests are allowed at 1/sec and 1,000/day on Free, 10/sec on Pro and 40/sec on Business+. Resource-Intensive requests are counted per minute: 10/min and 30,000/day on Free, 10/min on Pro and 20/min on Business+.

On the Pro and Business+ tiers, the two categories also share one combined daily limit, which is 30,000/day on Pro and 60,000/day on Business+. A Heavy call and a Resource-Intensive call both count against that same daily pool. Business+ covers Business, Education, Enterprise and Partners accounts.